A marina-management app logs duplicate-link failures only in its browser callback, and one harbor's signup dies later with nothing recorded. The app uses linked billing in Claude Platform OAuth (beta), where a connection ties a customer's Claude organization to one of the app's user profiles.

The missing log entry is a second delivery route for `user_profile_already_linked`. The code exchange at the token endpoint returns that error when the conflicting connection was made after the person approved. The route that the app already handles is the redirect URI, which carries `error=user_profile_already_linked` together with the app's `state` value if the person returns to the app.

Both places need a handler. An earlier check isn't available, because the pushed authorization request succeeds even when the conflict exists. On either route, no connection is made.